Six uses are named for one advisor-focused plugin on the Claude marketplace. Two concern client meetings: Pre-Meeting Prep and Post-Meeting Follow-Up. Two produce briefs: Estate Brief and Tax Brief. The remaining pair are Portfolio Rebalance Review and Compliance Check. All six come from the marketplace listing of the Financial Advisors plugin, which introduces them with the words "You can use Financial Advisors for:".